To work out whether a user-defined tool in a streaming Claude API request will be buffered (each parameter value held and validated first) or fine-grained (input sent unvalidated as it is generated), check the tool definition first and the request headers second. A definition that says `true` gets fine-grained delivery, and one that says `false` stays buffered. With no value given, buffering applies unless the `fine-grained-tool-streaming-2025-05-14` beta header is present, in which case the tool streams fine-grained. The optional field holding that value is `eager_input_streaming`.